# Teacher notes, not assessment specs: the voice of the k12-check-for-understanding teacher guide

The `k12-check-for-understanding` skill, published in Anthropic's `anthropics/k12-teacher-skills` repository, builds a short math check together with a guide for the teacher. Its instruction for the guide's prose fields is that Claude should write them as teacher notes rather than as assessment specs. An assessment spec describes how a test was designed, whereas a teacher's note describes what students do.

Four rules define the style. Each sentence carries a single thought. Sentences stay under about 35 words. The student is the grammatical subject. Where a technical term is needed, the plain phrase comes first and the term follows in parentheses.

A pair of sentences in the skill shows the distinction. "Students can locate a non-unit fraction on a number line by counting the total number of equal parts (denominator)…" is a teacher's note: students are the subject, and "denominator" arrives in parentheses after the everyday wording. "Reveal whether a student can coordinate both parts of locating…" fails the test, because it describes the design of the check.

The guide's Focus callout, the box that states what the check is about, applies these rules in three or four short sentences, each with one thought and with students as the subject. It says what students do in a teacher's words. It gives a sentence of their own to the constraints that the confirmed focus carries, which are the number range, denominator set, operation and representational form. It also explains why this focus matters now. The callout presents all of this as a fact about the mathematics and does not recount how the focus was settled.